`memory_precondition_failed_error` means that the hash sent in a `content_sha256` precondition on `client.beta.memory_stores.memories.update` did not match. The status code is `409`. It arises with Claude Managed Agents memory stores (public beta), where each memory is a text file that concurrent writers may change. The remedy is to re-read the memory and retry against the fresh state. A different `409`, `memory_path_conflict_error`, concerns occupied paths, so the error name shows which problem occurred.